Someone who wants to build an app and manage it afterward without programming, and who would like to do that from inside a Claude conversation, can find a connector for the purpose in the Claude marketplace. It uses AI to create and manage no-code apps directly in Claude. The connector is called Jotform App Builder, and its marketplace page is claude.com/marketplace/plugins/jotform-apps.